**Two JSON files that give a sandbox its customer token**

One file carries the Linked billing customer's access token together with its expiry, a Unix timestamp in seconds:

```json
{"type": "oauth_token", "access_token": "sk-ant-oat01-...", "expires_at": 1793635200}
```

A second file declares how the client authenticates, and it omits `client_id`:

```json
{"version": "1.0", "authentication": {"type": "user_oauth"}}
```

Save the token file as `credentials/customer.json` and the profile as `configs/customer.json`. Both folders are siblings within the agent sandbox's configuration directory. Linked billing belongs to Claude Platform OAuth, a Beta Service whose behavior can change.